Cotality's MCP server is illustrated in its Claude marketplace listing with three example uses. The first is looking up ownership and property characteristics for specific addresses. The second is pulling climate risk scores for a portfolio. The third is checking home price trends and forecasts for a given market. Cotality presents all three as tasks carried out in Claude.